**Cheat sheet: Security posture attestations, event by event**

An attestation on the Security posture page in claude.ai records an organization's standing on a security control. Anthropic holds the latest one for each control as *fields* (value, time, attesting account, and so on) plus a *comment* (the written answer saved with it).

**Ends storage**
- *Clear.* Anthropic stores both parts until someone clears the attestation.
- *Delete the organization.* Storage also ends when Anthropic deletes both parts along with the organization.

**Changes what is stored**
- *Attest again.* Unless the save is refused, the fields are replaced. The comment has three possible outcomes: kept, replaced, or deleted.
- *Delete the attester's account.* The fields stay, minus that person's account, and the comment stays. The Activity Feed can hold its own record of who attested, and deleting the account does not remove it.

**Leaves both parts stored**
- *Reach the end date.* Fields and comment are kept.
- *End automatically.* The same result applies.
- *Outlast the custom conversation retention period.* That period passing removes neither part.
- *Turn Security posture off, or lose its availability.* Both parts are kept, but nobody can view or clear attestations or comments on the page for as long as that state lasts.

**Caveat on clearing and replacing**
An error during either operation might leave the comment stored.